### Too slow counts as wrong, doesn't it?

**Asker:** My view: if a case in our Claude eval runs past the total time limit, it didn't deliver, so it earns a 0. Why would I treat it differently?

**Answer:** An attempt stopped by the per-case wall-clock ceiling never produced a scorable output, and the cause can be plumbing, such as a hung streaming connection. Scoring it zero charges that to the model and contaminates the headline number. The attempt goes to `errors.jsonl`, the sidecar file for attempts with no scorable output, with timeout as its failure class. It is never scored as a zero, and it stays out of `results.jsonl`, where it would occupy that `(case, rep)` slot and block resume.